**Q: I've drafted plenty of covenants. When the hiring-review skill in Anthropic's claude-for-legal repo researches enforceability, which factors is it told to cover?**

Besides identifying the specific type of covenant, the hiring-review skill in the employment-legal plugin lists these points for Claude to note in the employee's jurisdiction:

- any salary or income threshold that conditions enforceability
- any notice, consideration or garden-leave requirements
- any industry-specific carve-outs, with healthcare and broadcasting given as examples
- duration and geographic-scope reasonableness tests
- choice-of-law and choice-of-forum enforceability for out-of-state covenants

The skill names these as research topics and does not supply the rules themselves. Claude is told to find the currently operative rules for each covenant in the offer, cite primary sources and verify currency.